**What does an agent loop look like that reminds Haiku to use the advisor only if it hasn't?**

This Python SDK loop pairs a `claude-haiku-5-5` executor with a `claude-opus-5-6` advisor through the beta advisor tool:

```python
client = anthropic.Anthropic()

NUDGE_TURN = 2
NUDGE_TEXT = (
    "You have not consulted the advisor yet. If the task has a non-obvious "
    "design decision or a failure mode you haven't ruled out, call advisor "
    "now before committing to an approach."
)
MAX_TURNS = 10


def run_your_tools(content):
    # Replace with your tool dispatch.
    return [
        {
            "type": "tool_result",
            "tool_use_id": block.id,
            "content": "Replace with your tool output.",
        }
        for block in content
        if block.type == "tool_use"
    ]


tools = [
    {"type": "advisor_20260301", "name": "advisor", "model": "claude-opus-5-6"},
    # ... your other tools
]
task = "Build a concurrent worker pool in Go with graceful shutdown."
messages = [{"role": "user", "content": task}]
advisor_called = False

for turn in range(1, MAX_TURNS + 1):
    response = client.beta.messages.create(
        model="claude-haiku-5-5",
        max_tokens=4096,
        betas=["advisor-tool-2026-03-01"],
        tools=tools,
        messages=messages,
    )
    messages.append({"role": "assistant", "content": response.content})
    advisor_called = advisor_called or any(
        block.type == "server_tool_use" and block.name == "advisor"
        for block in response.content
    )
    if response.stop_reason == "pause_turn":
        continue
    if response.stop_reason != "tool_use":
        break

    results = run_your_tools(response.content)
    if results:
        messages.append({"role": "user", "content": results})
    if turn == NUDGE_TURN - 1 and not advisor_called:
        messages.append({"role": "user", "content": NUDGE_TEXT})
```

On `pause_turn`, re-sending lets the API complete the pending server tool. Any other stop reason besides `tool_use` ends the loop. After a `tool_use` stop, the tool results go in first, and the reminder follows if no advisor call has occurred by the turn before `NUDGE_TURN`. `MAX_TURNS` caps the loop at 10.